**In Go, `ProjectName` from Get Project Usage is `""` for a few `chan_` IDs. SDK bug?**

Not necessarily. Get Project Usage gives no name for a private project, a deleted project, or a project with no name, and the Go SDK represents that as an empty string. The field is `project_name` in the API, where the value is `null`. Java and PHP call it `projectName`, and C# and Go call it `ProjectName`. Python shows the missing value as `None`, Ruby as `nil`, and Java as `Optional.empty()`. So when you label project rows from the Usage and Cost Analytics API (beta header `analytics-usage-cost-2026-08-24`), you might not be able to match those `chan_` IDs to names.